`deny` is the answer to give a paused tool call in Claude Managed Agents when nobody is watching the run. A call can pause for approval under the `auto` permission policy, and the application replies with `allow` or `deny`. Answering `allow` to every paused call is never the right approach. With the Ruby SDK's beta events method, where `event` is the paused tool-use event, the denial looks like this:

```ruby
client.beta.sessions.events.send_(
  session.id,
  events: [{
    type: "user.tool_confirmation",
    tool_use_id: event.id,
    result: "deny"
  }]
)
```